**Q: A colleague's Zoom clips need to go to a new owner. Can the API do that, and can I check on it afterwards?**

Yes to both. The Zoom Clips API has two operations under its Transfer tag:

```http
POST /clips/transfers
GET /clips/transfers/{taskId}
```

`POST /clips/transfers` transfers the owner of clips, and its operation ID is `Transferclipsowner`. `GET /clips/transfers/{taskId}` checks the status of a transfer task, and its operation ID is `Transfertaskstatuscheck`. The status path takes `{taskId}`, the ID of the transfer task, and neither path contains a `{clipId}`. Both operations appear in the Clips reference of the partner-built Zoom plugin for Claude, which recommends confirming exact scopes on the Zoom API Hub operation page before implementation.